Twenty sample transactions, written one per line with their 1024-dimension embeddings already computed, supply the data for a fraud-review agent in Anthropic's claude-cookbooks repository. They are stored as `seed_transactions.jsonl` in the `mongodb_on_cma/` example-data directory. The agent is built on Claude Managed Agents, Anthropic's hosted runtime for stateful, tool-using agents, and is grounded in retrieval from MongoDB Atlas. The notebook that reads the file, in a run of about 4 minutes, is `CMA_with_mongodb_atlas.ipynb`.